**Q: So did Montgomery County Food Bank just give all 46 employees a paid Claude seat?**

It did not. About 14 staff held paid seats, according to the Claude case study. Jay Martin, the Marketing and Communications Manager, reserved them for people who would use tools such as Claude Cowork in depth, and he showed each team how to build a Claude project that holds its own documents. Usage differed by role. Martin himself used Claude in Chrome daily for form building and website editing. The Programs, Sourcing and Operations teams used Claude inside the food bank's Microsoft apps to build slide decks, dashboards and one-pagers.